The finance lead at a software company is forecasting usage and asks what it costs to have Claude sit in on calls, take notes and build things.

For Claude Meetings, Anthropic set out the beta terms for Team and Enterprise plans. During the beta, Claude's notes and transcripts are free. Its answers in calls are free too, with one exception: an answer that uses one of your connected tools counts toward the plan's usage. The docs, whiteboards and other artifacts Claude makes in a call have a fixed date: they are free through February 10, 2027. For the forecast, tool-backed answers are the item that draws on usage during the beta, and February 10, 2027 is the date to mark.